Zoom Webhooks, the server-side HTTP event pattern, are rated by the "Retrieve Meeting Details and Subscribe to Events" guide in the partner-built Zoom plugin for Claude as medium latency, account-level in scope and low in setup complexity. The guide names standard backend processing as their best use. Its skill chain for backend event processing is `zoom-rest-api` → `webhooks`, in two steps: first get the meeting, then filter the webhook events.